A row in Claude Code's agent view can cut off the very question a blocked background session is asking. Two releases addressed that. Version 2.1.205 displayed the whole status sentence, with a waiting session's precise question placed over the reply input. Version 2.1.207 led with whichever sentence the row had shortened and condensed the wait time into one line, for example `waiting 3m`. Both changes were made to the peek panel. Agent view is in research preview, so its interface may change.